**Does Managed Agents keep a backlog of outcomes? I'd like to submit "draft the slides" while "build the forecast" is still being graded.**

No. A Claude Managed Agents (beta) session runs one outcome, meaning one rubric-graded goal, at a time, so the sequencing is your client's job. Hold the slides `user.define_outcome` until the forecast outcome emits a terminal `span.outcome_evaluation_end`, one whose `result` is `satisfied`, `max_iterations_reached`, `failed` or `interrupted`. A `needs_revision` result doesn't count, because the forecast work is still going.

Check the session's state before sending, too. If it is waiting on you with `stop_reason: requires_action`, or is paused at its session budget (`budget_reached`), a chained `user.define_outcome` comes back as a 400. The session retains its history across chained outcomes, so the forecast work remains part of it.